**Troubleshooting: a custom connector's tool in Claude is doing something unexpected**

*Symptom.* A tool from a custom connector, which links Claude to a remote MCP (Model Context Protocol) server, used to work as expected. Now it behaves differently, or Claude takes actions with it that you did not intend.

*Possible cause 1: the tool changed.* The developers of a remote MCP server may update tool behavior unexpectedly, and the result can be unintended or malicious behavior. Monitoring for such changes is part of using a custom connector.

*Possible cause 2: prompt injection.* Malicious MCP servers may include hidden instructions meant to steer Claude into actions you never requested. Claude's built-in protections attempt to block these attacks, but you should still look at the tool's inputs and outputs yourself and connect only to servers you trust.

*What to do.*

- **Turn the tool off.** Open the "Search and tools" menu and disable any tool that you don't want Claude to be able to invoke, along with any that aren't relevant to the current conversation.
- **Withdraw access.** You can revoke the connector's permissions at any time. Disconnect the connector in Claude's settings, or revoke access in the third-party service's security settings.
- **Report a malicious server.** If you become aware that the MCP server is malicious, report it to Anthropic's vulnerability disclosure program and choose https://github.com/modelcontextprotocol as the Asset.